A ferry operator's timetable agent is moving into a network segment where outbound traffic has to be listed in advance. The developer configured a server, a database and workers, never touched a model setting, and has left the outbound list blank.

The list needs an entry for model calls. Self-hosted Claude Managed Agents puts the service and the sandboxes on your infrastructure, but the model runs at Anthropic or at a provider that you choose. The default inference provider, the destination of the server's model calls, is the Claude API. Unless you configure another one, each model call sends the conversation so far out of your network to the Claude API, tool inputs and tool results included.

The alternatives are Amazon Bedrock, Claude Models on Google Cloud (Google managed), Microsoft Foundry, or your own model gateway. Model calls are one connection; review the server's other connections too.